**Who decides on starting or pausing a scheduled task**

Starting one of the user's scheduled tasks immediately, and letting a scheduled run pause its own task, can both go ahead without a prompt in Claude Desktop on a third-party (3P) deployment. The conditions are version 20.12914.0 or later, macOS or Linux, and the Claude tab in Auto mode. Under them, the safety classifier makes the decision, while any managed `"ask"` or `"blocked"` policy stays in force.